Restarting `kubectl port-forward` is the fourth and final step of starting a new release of self-hosted Claude Managed Agents on Kubernetes. It applies to operators who reach their server through that command. The three steps before it are checking `pg_stat_activity` for long-running queries or transactions, upgrading the server chart (`kubernetes/server/chart`), and upgrading the sandbox chart (`kubernetes/chart`).